**Q: My project-specific shell aliases vanished in sandboxed Claude Code sessions on my Mac. Why?**

Claude Code 2.1.349 changed sandboxed sessions on macOS and Linux to run shell startup files in an empty folder. As a result, project-only aliases and functions don't load. In Claude Desktop, variables don't load either; set `env` in settings for those.

The same release added a related check. If your shell reads a startup file like `.zshenv` for every command, a sandboxed session asks before a Bash command that sets a variable runs outside the sandbox. In `claude -p`, the session refuses such a command instead of asking.